`archive` and `delete` are not both present on every Managed Agents accessor in the Anthropic Rust SDK's beta API. Vaults, vault credentials and memory stores have both methods. Deployments and session threads have `archive` only, with no `delete`. Session resources are the reverse case, offering `delete` and lacking `archive`.

```rust
client.beta().vaults().archive(vault_archive_params).await          // both exist
client.beta().vaults().delete(vault_delete_params).await
client.beta().deployments().archive(deployment_params).await        // archive only
client.beta().sessions().resources().delete(resource_params).await  // delete only
```